# Design note: a single-file TypeScript script for the Claude API

**Goal.** One small file that sends a question to `claude-opus-5-6` through the Anthropic TypeScript SDK and writes the answer to the terminal.

**Project setup.** The package is initialized and its type set before the SDK goes in, in this order:

```bash
npm init -y
npm pkg set type=module
npm install @anthropic-ai/sdk
```

**The file.** `quickstart.ts` imports the client class and awaits the request directly at the top level:

```typescript
import Anthropic from "@anthropic-ai/sdk";

const client = new Anthropic();

const message = await client.messages.create({
  model: "claude-opus-5-6",
  max_tokens: 1000,
  messages: [
    { role: "user", content: "List three ways to learn touch typing." }
  ]
});

for (const block of message.content) {
  if (block.type === "text") {
    console.log(block.text);
  }
}
```

**Request fields.** The script sends the same three items as the Claude API quickstart's other SDK examples: a model, a max-tokens value of 1000, and a messages list with one user message. The TypeScript field keeps the snake-case name `max_tokens`, which Python shares. A C# or Go version would write `MaxTokens`.

**Output handling.** The reply's `content` is a list of content blocks, each with a type. The script walks the whole list and prints a block only when it is text. A version in another language keeps the loop and swaps the test:

- Python: `block.type == "text"`
- TypeScript: `block.type === "text"`
- C#: `block.TryPickText(out var textBlock)`
- Go: `block.AsAny().(anthropic.TextBlock)`

**Running.** `npx tsx quickstart.ts` executes the file, with credentials coming from an `ant auth login` sign-in or from `ANTHROPIC_API_KEY`.